At a publishing house, an engineer called Wei Lin has revised the skill the editors rely on. She wants to add the revision to the existing skill and later see all the revisions it has.

The Claude API's beta Skills API handles this with skill versions, which are nested under the skill they belong to. Their path is `/v1/skills/{skill_id}/versions`, with the skill's identifier in place of `{skill_id}`. Sending POST to that path is Create Skill Version, and sending GET to it is List Skill Versions, which lists that skill's versions.

```
POST /v1/skills/{skill_id}/versions
GET  /v1/skills/{skill_id}/versions
```

Because versions sit beneath their skill, Wei Lin needs the editors' skill ID for both requests. She uses POST for the new version and GET to review the list.